**Handoff contracts in Claude for Manufacturing**

Handoff contracts are the files under `shared/contracts/` in the Claude for Manufacturing plugin, which lives in the GitHub repository anthropics/claude-plugins-official. Each file defines the shape of the data that one skill emits and another skill consumes. The README for the folder opens with its premise: "A chain is not its steps. It is the joins between them, and the joins are where the wrong answers live." A chain here is a sequence of skills in which one skill's output becomes another skill's input.